**SEP-2148 and the MCP contributor ladder: an overview**

The Model Context Protocol (MCP) project has a formal contributor ladder, a defined sequence of roles that people move through as they take on more responsibility. It was established by SEP-2148, titled "MCP Contributor Ladder", a SEP of type Process. David Soria Parra and Sarah Novotny wrote it, David Soria Parra sponsored it, and it was submitted as PR #2148 with a creation date of 2026-01-15.

The ladder sets out roles, responsibilities and advancement criteria from a first-time contributor up through Core Maintainer. Its purpose is to let community members see how they can grow their involvement and influence in MCP.

Six roles are defined: Contributor, Member, Maintainer, Core Maintainer, Lead Maintainer and Community Moderator. The last of these is a parallel track rather than a rung in the main sequence.

The authors gave five needs as the motivation:

1. Contributor development, meaning a visible path from first contribution to project leadership.
2. Trust building, so that merge rights and other high-privilege responsibilities are earned over time.
3. Organizational diversity.
4. Scalability.
5. Recognition of the effort that contributors invest.

They argued that without a ladder, decisions about advancement become ad-hoc, potentially inconsistent and opaque to the community.

SEP-2148 has reached Final status and is preserved as a historical record of the design as it was accepted. Changes made after finalization are not reflected in it, and the current MCP specification and its changelog are the authoritative requirements.